Supermetrics Marketing Analytics is a plugin listed in the Claude marketplace, where an "Add to Claude" button lets a user add it to Claude. Its listing describes it as a way to analyze and manage ad campaigns and social media. The kinds of analytics it names are PPC (pay-per-click advertising), SEO (search engine optimization), ecommerce and social media analytics.